Ingrid copied her "no check-in for 60 seconds" alert from the machines that execute Claude Code sessions over to the process that launches them. The copy fires while slow launch scripts run, yet it stays quiet when check-ins are actually failing.

Both symptoms come from how `claude_code_self_hosted_orchestrator_last_poll_age_seconds` works in Claude Code self-hosted environments (public beta, Team and Enterprise plans). On the orchestrator, which starts runners as sessions queue, this series counts seconds since the last poll attempt, success or failure. The runner's identically named metric counts from the last success. Failing polls therefore keep the orchestrator's number low, and she should pair it with `claude_code_self_hosted_orchestrator_connected`, which drops to `0` after a failed poll.

The orchestrator's poll loop also waits on hook execution. Her threshold should sit above `--hook-timeout` plus a margin, around 90 seconds at defaults, rather than a flat 60.